Ten runs per configuration, 170 in total, make up the results of Anthropic's internal defect-search benchmark on Claude Managed Agents. The benchmark measures how well a configuration finds 130 planted defects in about 22 million tokens of code from 14 public Python packages, which is more than one context window holds. Grading is deterministic. Of the runs, 51 took place on October 27 to 29, 2026, and 69 on November 2 to 3, 2026. The remaining 50 were Claude Fable 5.2's, on November 3 to 4, 2026, before that model's release.